**The short reference on an async call, and what it isn't**

The short reference is a label that each async call receives through text that the Claude API adds to tool results. An async call is one that the application answers with `status: "running"` and completes later. Claude alone uses the reference. It differs from the call's `id`, and application code has no reason to handle it: the application doesn't send it and doesn't parse it. Its presence in some text also does nothing to prove that the text is a real result.